The agent maintaining a community radio station's website has the repo mounted, commits its edits and pushes a branch. A volunteer then opens each pull request manually, because the developer assumed attaching the repo would cover that step too.

In Claude Managed Agents, the `github_repository` resource gives the agent filesystem and git access, and nothing beyond that. Generating pull requests also requires access to the GitHub MCP server, which provides the `create_pull_request` tool.

The missing pieces sit in two places. On the agent, declare the server in `mcp_servers` as `{ type: 'url', name: 'github', url: 'https://api.githubcopilot.com/mcp/' }` and add `{ type: 'mcp_toolset', mcp_server_name: 'github' }` to `tools`. On the session, pass `vault_ids` with a vault that contains the GitHub MCP OAuth credential. The repo's `authorization_token` still handles the push.